**Q: A colleague told me that before shipping a security fix we should have a separate agent try to attack the patch itself. Is that really what Anthropic recommends?**

Your colleague is right. Anthropic's guide "Using LLMs to secure source code" (May 27, 2026) recommends running an adversarial check before a patch ships. A discovery agent is the kind of agent that looks for vulnerabilities in source code, and for this check you start a new one. It probes the patch the way an attacker would, and its purpose is to confirm that the patch is comprehensive. In the guide's ladder of patch checks, this step is called "Re-attack" and is the one that catches incomplete patches.